A freelance web developer named Tobias began nearly every message to Claude Code with "keep it short." He was tired of retyping the instruction and suspected the tool had a setting for how its replies are styled.

Claude Code has output styles, and the `/output-style [style]` command works with them from inside a session. Run with no argument, it lists the output styles. Given a style name, it switches the session to that style. For shorter replies, Tobias types:

```
/output-style concise
```

Like any Claude Code command, it is recognized only at the start of a message, and the text after the command name is its argument. The command requires Claude Code v2.1.269 or later, so Tobias checked that his installation was at least that version before trying it.